**Can I estimate the token cost of progress updates by tokenizing the text I get back?**

No, because the returned text isn't what gets counted. A progress update (beta) is a short note that supported models, such as Claude Opus 5.6, write between tool calls, and the Claude API returns a summary of it in a `thinking` block. Usage is based on the note itself: it counts toward `usage.output_tokens` at its full length, whatever the length of the summary.

The block type can mislead you here too. Although the update is delivered as a `thinking` block, the note is not included in `thinking_tokens`, so that figure won't account for it.